A platform engineer named Malik is tired of switching windows. He edits code in Claude Code, moves to his Dynatrace monitoring to check something, and then comes back having lost his place. He would like to query live data from where he is already working, and he wants to know what parts make that possible.

The Dynatrace plugin for Claude Code combines two pieces. Dynatrace Skills are observability skills that cover areas such as DQL query patterns, log analysis and problem investigation. The Dynatrace MCP server provides live platform access. The plugin's Claude marketplace listing describes using the skills alongside the MCP server so that users can query their Dynatrace environment without leaving Claude Code. For Malik, the server supplies the live access, and the skills cover the query patterns and investigation work.